An agent that sends HTML-formatted email needs a way to tell whether the rendered result matches the request. One option Anthropic describes is to screenshot the generated email and hand the image back to the model for verification and iterative refinement. Screenshots or renders can likewise help on other visual tasks, such as generating or testing a UI. In "Building agents with the Claude Agent SDK" (September 29, 2025), this verification approach is called visual feedback.